Blackthorn Forge MCP, the MCP server that lets Claude operate Blackthorn Events, connects to Salesforce using OAuth 2.0 + PKCE for authorization. Blackthorn's Claude marketplace listing gives two different tool counts. Its body text says that after connecting, Claude gets 94 tools across the event lifecycle, while its headline describes "over 100 available tools."